**What env vars and setup does the Python MCP-serving worker need before it boots?**

For a Claude Managed Agents (beta) self-hosted sandbox, set `ANTHROPIC_ENVIRONMENT_KEY` and `ANTHROPIC_ENVIRONMENT_ID`, and create the working directory (`/workspace` here), which must exist before the worker starts. The client authenticates with the environment key, so your Claude API key stays off this host. `async_mcp_tool` converts each MCP tool, and `EnvironmentWorker` serves the results alongside the built-in toolset:

```python
import asyncio
import os
from datetime import timedelta
from anthropic import AsyncAnthropic
from anthropic.lib.environments import EnvironmentWorker
from anthropic.lib.tools.agent_toolset import beta_agent_toolset_20260401
from anthropic.lib.tools.mcp import async_mcp_tool
from mcp import ClientSession
from mcp.client.streamable_http import streamable_http_client

MCP_SERVER_URL = "http://mcp.internal.example.com:8000/mcp"


async def main() -> None:
    environment_key = os.environ["ANTHROPIC_ENVIRONMENT_KEY"]
    environment_id = os.environ["ANTHROPIC_ENVIRONMENT_ID"]
    async with (
        streamable_http_client(MCP_SERVER_URL) as (read, write, _),
        ClientSession(
            read, write, read_timeout_seconds=timedelta(seconds=60)
        ) as mcp_session,
        AsyncAnthropic(auth_token=environment_key) as client,
    ):
        await mcp_session.initialize()
        listed = await mcp_session.list_tools()
        mcp_tools = [async_mcp_tool(tool, mcp_session) for tool in listed.tools]
        await EnvironmentWorker(
            client,
            environment_id=environment_id,
            environment_key=environment_key,
            workdir="/workspace",
            tools=lambda env: [*beta_agent_toolset_20260401(env), *mcp_tools],
        ).run()


asyncio.run(main())
```